Lena administers a university's shared server and is deciding who may read which directories. She asks which file would let a colleague approve network access for a running agent.

In the openshell-policy design of anthropics/claude-quickstarts, that is the gateway client certificate, which authenticates to the NVIDIA OpenShell gateway. It can approve rules, create sandboxes and read sandbox logs. The reviewer service, the audit collector and the dispatcher (through the `openshell` CLI) hold it, and it never reaches a workload container, where the Claude Managed Agents agent's tools run.

Running `make pki` writes the certificate under `state/openshell/pki`, readable by its owner only. Whoever holds it has the last word on a sandbox's policy until that session's next `verify-sandbox`, the proof that the sandbox's policy fits its signed ceiling. With `stack/openshell`, each sandbox's supervisor container holds the certificate as well.